Your customer-managed key (CMEK) controls whether Anthropic can decrypt the Claude Platform data that the key protects. It lives in your own key management service. After you revoke or disable it and it stops working, that data stays undecryptable to Anthropic until you do one of two things: re-enable the key, or restore Anthropic's access to it. Deletion is a different matter, since you can't undo deleting the key.